Mechanics at a motorbike workshop ask Claude about service manuals through a Java app. The developer has been saving each manual's local path in a table as the handle for later use, and wonders whether that is the right thing to keep.

With the Claude Files API, the value to save is the file ID. In the Claude Java SDK, an upload returns a `FileMetadata` object, and its `id()` method gives the string that identifies the uploaded file. That string references the file from a message, through a document block:

```java
// meta is the FileMetadata returned by client.files().upload(...)
String fileId = meta.id();

DocumentBlockParam doc = DocumentBlockParam.builder()
    .fileSource(fileId)
    .build();
```

A file ID is also the argument of `client.files().delete`, `.download` and `.retrieveMetadata`, so the table's column should hold IDs. Using `client.files()` with no beta header requires SDK 2.56.0 or later.